**Our CI pipeline has only a Claude Console API key. What can it still do with telemetry destinations, and what should it use to edit them?**

Since December 9, 2026, API keys from the Claude Console, including Admin API keys, can only view and test telemetry destinations. Adding, changing, disabling, or deleting one takes one of these:

- The Claude Console
- A sign-in to the `ant` CLI as an admin
- A service account's `org:admin` token

For an unattended pipeline, the service account's `org:admin` token is the option to look at. Check the job's environment too: with a sign-in or a token, `ANTHROPIC_API_KEY` has to be left unset, so remove that variable from the step that edits destinations.